**Q: I archived a couple of dreams last week and now they're gone from my list results. Did archiving delete them from the Claude API?**

Their absence from the list is the default behavior of the beta List Dreams endpoint, `GET /v1/dreams`, which skips archived dreams unless you ask for them. The optional boolean query parameter `include_archived` controls this and defaults to `false`. Set it to `true` to see archived dreams alongside the others:

```bash
curl "https://api.anthropic.com/v1/dreams?include_archived=true" \
    -H 'anthropic-version: 2026-10-21' \
    -H 'anthropic-beta: dreaming-2026-04-21' \
    -H "Authorization: Bearer $ANTHROPIC_API_KEY"
```